**Go SDK, async tools: how are the wait tool and the running status spelled?**

Async tools on the Claude Messages API let you answer a slow tool call immediately with a running result and deliver the final result later. In the Claude Go SDK, create a client with 10 retries:

```go
client := anthropic.NewClient(option.WithMaxRetries(10))
```

The wait tool, which Claude calls when it can only wait for a result, goes in `tools` as this entry:

```go
{OfWaitTool20261101: &anthropic.WaitTool20261101Param{MaxWaitSeconds: anthropic.Int(600)}}
```

To mark a call as still in progress, set this field on an `anthropic.ToolResultBlockParam`:

```go
Status: anthropic.ToolResultBlockParamStatusRunning
```

The value 600 is the longest single wait in seconds. The API tells Claude that limit, and your own code applies it.